**Decision guide: placing a Claude Tag data agent in Slack**

These questions draw on the practices that Anthropic's data team published on August 13, 2026, for Claude Tag, the basis of its Slack data analytics agent.

**Should this channel get the agent?** Ask whether its members should be able to read everything the agent can query, because adding Claude Tag effectively grants them that. The team views the agent as a shared read replica of the governed warehouse and tries to scope it accordingly. At Anthropic the decision sits with the data team: one of its members adds Claude, and the team owns the list of channels.

**Thread or DM?** The team recommends shared channels and threads. In an open thread, onlookers learn what broke and how it was fixed without anyone drafting a summary, and people who know something relevant can contribute. The thread can also be reviewed later as a historical record.

**Wait to be tagged, or read along?** In any channel you choose, Claude can be allowed to be more proactive and step in when needed. One data point from Anthropic: in one of its data channels, during the month before the article, more than 75% of posted questions were answered by Claude Tag, typically within a minute or two, even when nobody called it.

**Is the job recurring?** If so, ask Claude to create a loop, which handles a cyclical task on a schedule or in response to unusual changes. Anthropic built loops for readouts before a weekly standup, test monitoring, observability, and triage. If candidates aren't obvious, ask @Claude which repetitive jobs it has seen in your channels.